**List Agents on Google Cloud (Anthropic managed)**

List Agents, from the Managed Agents beta, is called on Google Cloud (Anthropic managed) through `claude.googleapis.com`. The URL embeds the Google Cloud project, the location `global` and the workspace ID, and ends in `/invoke/v1/agents`. Authentication uses a bearer token printed by gcloud, and the version and beta headers are sent alongside it.

```bash
curl https://claude.googleapis.com/v1/projects/$ANTHROPIC_GOOGLE_CLOUD_PROJECT/locations/global/workspaces/$ANTHROPIC_GOOGLE_CLOUD_WORKSPACE_ID/invoke/v1/agents \
    -H 'anthropic-version: 2026-10-21' \
    -H 'anthropic-beta: managed-agents-2026-04-01' \
    -H "Authorization: Bearer $(gcloud auth application-default print-access-token)"
```